An overnight workflow scored 4,000 accounts, Anthropic says, so that account executives knew where to focus. Sales reps do their prospecting from the interactive dashboard that this workflow ships. It is the account-scoring routine in Claude Cowork, one of three workflows shown in Anthropic's on-demand webinar "How Anthropic's sales team run their week with Cowork."